Parallel reading with combined findings is the basic pattern of a dynamic workflow run in Claude Managed Agents (beta): agents each take part of the material and the results are merged. What it delivers is speed and coverage. Quality rises through a separate step, a review of every item by a second agent, which the agent's system prompt has to ask for. That step adds about one agent per item, and every agent in a run uses tokens, so it is a deliberate choice for jobs where a miss is costly.